**Samsung Internet and its Chromium base**

Samsung Internet is a Chromium-based browser that follows its own versioning scheme, so its version numbers differ from those of Chromium. The browser support reference for the Zoom Meeting SDK for Web, part of the partner-built Zoom plugin for Claude in anthropics/knowledge-work-plugins, maps three releases. Samsung Internet 20.0 is based on Chromium 106, Samsung Internet 21.0 on Chromium 111, and Samsung Internet 22.0 on Chromium 118.